Amara freelances and must quote a price for adding video to a client's Windows desktop app. To estimate the hours, she needs to know how much work each way of showing Zoom Video SDK video takes.

The comparison table in the Zoom plugin's Windows Video SDK guide, part of Anthropic's knowledge-work-plugins repository, gives her figures. The Canvas API, where the SDK draws into her window, takes 3 lines of code, is hardware-accelerated, delivers what the guide calls professional quality, and is recommended for standard apps. The Raw Data Pipe, where her code receives frames and renders them, takes 50+ lines of code, is CPU-bound, has quality that depends on the implementation, and is recommended for advanced processing. Her client wants ordinary video calls, so the Canvas API column describes the job she is quoting.